**Q: Our platform team renamed Opus 4.8 to `my-gateway-opus` on the LLM gateway. It's the same model underneath, so how do I get Claude Code to treat it as Opus 4.8 and use the right context size?**

Map the two names. When an unrecognized ID is your gateway's or provider's own name for a model Claude Code already knows, add an entry to the `modelOverrides` setting that maps the Anthropic model ID to your ID. The Anthropic ID is the key and your ID is the value:

```text
"claude-opus-4-8": "my-gateway-opus"
```

That gives Claude Code the model's real context window in place of the one it assumed. As an alternative, list your ID in a row of the `modelPicker` setting, which defines entries for the `/model` picker, and set that row's `behavesAs` to the model it stands for.